**A role allows the surface, yet nobody can use it**

Suppose a group's role in Claude Enterprise includes Claude Cowork, but no member of the group can open it. A grant on the role is only one of two conditions, and it has no effect while the surface (a place where members use Claude) is off for the organization as a whole. Each surface has such a switch, and its off position overrides every role. This switch is the organization-wide toggle, the ceiling on access. The second layer, which works only under that ceiling, is the role grant.